# Code review: the HTTP layer of a TypeScript MCP App server

A pull request exposes an MCP App server (a Model Context Protocol server whose tool has an interactive UI) through Express. In it, `createServer()` builds an `McpServer` from `@modelcontextprotocol/server` with a `name` and `version`, registers the tool and the UI resource, and returns the server.

```typescript
const server = createServer();

const expressApp = express();
expressApp.use(cors());
expressApp.use(express.json());

const handler = toNodeHandler(createMcpHandler(() => server));
expressApp.all("/mcp", (req, res) => void handler(req, res, req.body));
```

**Comment 1: every request gets the same server.** The function given to `createMcpHandler` is called once per request. Returning one prebuilt instance means concurrent requests share it. Pass `createServer` itself, so that each request builds its own `McpServer` with the tool and resource registered.

**Comment 2: browser origins aren't checked.** Add `originValidation` from `@modelcontextprotocol/express`. With the list `["localhost", "claude.ai"]`, browser requests coming from any other site are rejected.

**Comment 3: nothing listens.** The MCP Apps example server listens on port 3001, which puts the endpoint at `http://localhost:3001/mcp`.

The revised version applies all three comments. The middleware runs as `cors()`, then `originValidation(...)`, then `express.json()`, and `toNodeHandler` comes from `@modelcontextprotocol/node`.

```typescript
import { originValidation } from "@modelcontextprotocol/express";
import { toNodeHandler } from "@modelcontextprotocol/node";
import { createMcpHandler } from "@modelcontextprotocol/server";
import cors from "cors";
import express from "express";

const expressApp = express();
expressApp.use(cors());
expressApp.use(originValidation(["localhost", "claude.ai"]));
expressApp.use(express.json());

const handler = toNodeHandler(createMcpHandler(createServer));
expressApp.all("/mcp", (req, res) => void handler(req, res, req.body));

expressApp.listen(3001, (err) => {
  if (err) {
    console.error("Error starting server:", err);
    process.exit(1);
  }
  console.log("Server listening on http://localhost:3001/mcp");
});
```